Fourteen Claude models can keep working on the Messages API while a slow tool call stays open, grouped here by family:

- Fable: `claude-fable-5`, `claude-fable-5-1`, `claude-fable-5-2`
- Mythos: `claude-mythos-5`, `claude-mythos-5-1`, `claude-mythos-5-2`
- Opus: `claude-opus-4-8`, `claude-opus-5`, `claude-opus-5-5`, `claude-opus-5-6`
- Sonnet: `claude-sonnet-5`, `claude-sonnet-5-5`, `claude-sonnet-5-6`
- Haiku: `claude-haiku-5-5`

Which of these are offered depends on the platform in use. The capability they share is async tools, whose status is stable.